Matching or outperforming manual review on every measure tested was the result Anthropic reported in August 2026 after several months of safety work. The evidence came from analysis of real production sessions, a controlled study with 1,053 paid testers, internal red-teaming, and third-party red-teaming and prompt-injection evaluations. All of it addressed whether an automated classifier was as safe as, or safer than, an average user clicking through permission prompts. Anthropic did this testing before making auto mode the default in Claude Code.